**Beginner question: I resent my `tools` array on the second turn of a thread and got a 400, but there's no `error_code` to look up. Is that normal?**

Yes. In the message threads beta of the Messages API (header `message-threads-2026-08-12`), some 400 errors carry no `error_code`. Two examples are a continue request that lacks `previous_message_id` and a continue request that includes `system` or `tools`. Yours is the second kind.

Only the create request sends `system` and `tools`. A continue request sends just the messages since the previous response, plus:

```json
"thread": {"type": "continue", "previous_message_id": "<previous response id>"}
```

Omit both fields entirely, because sending either one as `null` is also a 400. Make sure your error handling copes with a thread 400 whose `error_code` is absent.